**Why a session trace has two event stream spans**

Seeing `anthropic.sessions.events.stream` twice in the OpenTelemetry trace of a Claude Managed Agents session is expected when the client follows the Claude Cookbook's Python loop and the agent calls a custom tool once. The first stream is read until the agent waits on the tool. The client runs it and returns a `user.custom_tool_result`, and that request begins a second turn, so the loop opens a fresh stream for it. The request between the two streams is `sessions.events.send`. Claude's OpenTelemetry support is a beta feature, so these names may change.